# Decision guide: removing a Slack channel from Claude Tag

The Remove Slack Channel endpoint of the Claude API (beta) takes a channel out of Claude Tag:

```
DELETE /v1/organizations/claude_tag/slack_channels/{id}
```

Four questions help decide whether and how to call it.

**Is anything in Claude Tag still needed?** Removal is permanent. The stored settings and Bundle Targets go immediately, and a background process then deletes the channel's sessions with their transcripts, its memory, its routines and the artifacts published from it. None of these can be restored. Slack's own channel and messages are not changed.

**Is the goal to keep Claude out of the channel?** Removal does not achieve that. It deletes the channel's own `enabled: false` together with its other settings, and the channel then inherits again. Claude's next use of the channel can set it up anew under a new identifier.

**What does `enabled` resolve to now?** While it resolves to `true`, the request is refused with 400 and `error.details.error_code` `slack_channel_enabled`, a guard against mistakenly removing a channel in use. The value that counts is the resolved one, which this read shows:

```
GET /v1/organizations/claude_tag/slack_channels/{id}?include_inherited=true
```

That request takes the settings levels above the channel into account, and it fails with 503 rather than resolve against a level that could not be read. Without the parameter, Get shows only what the channel stores, and a null there means that the setting is not set on the channel and is inherited.

**Has the channel been disabled?** If `enabled` resolves to `true`, the next step is to set `enabled` to `false` on the channel and then send the DELETE request.